The certificate authority (CA) that you bring to an MCP tunnel in Claude Enterprise has a type requirement and a use requirement. Its type must be a private, self-signed root. Its use must be dedicated to the tunnel, so a root that also serves other purposes doesn't qualify, even when it is private and self-signed.